Rosa leads a team that maintains several Claude-based assistants for a property management company. She is writing an internal admin tool and needs to add an assistant, browse them, edit one, retire one and see its past versions.

The Claude API beta reference provides six agent endpoints for this:

```
POST /v1/agents                       (create)
GET  /v1/agents                       (list)
GET  /v1/agents/{agent_id}            (get)
POST /v1/agents/{agent_id}            (update)
POST /v1/agents/{agent_id}/archive    (archive)
GET  /v1/agents/{agent_id}/versions   (list agent versions)
```

The HTTP method separates operations that share a path. On `/v1/agents`, `POST` creates and `GET` lists. On `/v1/agents/{agent_id}`, `GET` fetches the agent and `POST` updates it. Rosa wires her edit button to that `POST` request, her retire button to the `/archive` path and her history view to the `/versions` path.